**Two or three real rows per finding**

A count on a report shows that something is wrong but not what is wrong; a real record shows the nature of the problem. On that reasoning, HTML pages produced by Claude for Manufacturing skills give two or three actual rows alongside each finding instead of totals alone. The instruction appears under the table component of the plugin's artifact style guide, which says to always show example rows.